A product manager at a furniture retailer keeps her roadmap tickets in Jira, her specs in Confluence and her recorded walkthroughs in Loom. She spends much of each morning switching between tabs, and she wants to look things up and change them from the conversation she already has open with Claude.

The Atlassian connector in the Claude marketplace, at claude.com/marketplace/plugins/atlassian-connector, covers this. Its listing says it lets a person "Search, read and update Jira, Confluence, Bitbucket, Loom and other Atlassian apps with your existing Atlassian permissions." Her access through Claude therefore follows the access her Atlassian account already has. To start, she opens the listing and selects Add to Claude, which opens in a new tab. Which read, write and delete operations she can use depends on the settings her organization's admin has chosen for Atlassian's Rovo MCP Server, the server behind the connector.